The summary tab of a school bursar's budget workbook shows #REF! where the yearly total should be, and cell H15 on another tab shows #DIV/0. She has spent an hour clicking from formula to formula, trying to work out where the trouble begins.

Claude for Excel is made for this kind of hunt. It is an add-in that puts Claude inside Excel for Pro, Max, Team, and Enterprise plans, and it can locate the root cause of a calculation error and suggest a fix. In the add-in she names the error and where it appears:

"Find the source of the #REF! error in the summary tab."

For the second problem she points to the cell:

"Trace why cell H15 is returning #DIV/0."

She reads the suggested fixes and reviews any changes before she treats the budget as final.